OpenTelemetry spans are the Anthropic PHP SDK's tracing output: it emits one for each request that it sends. This happens on the condition that the PHP application has registered an OpenTelemetry tracer provider. Registering the provider is the application's job, and the resulting spans can then be sent on to an observability platform.